**An action teammates can type**

A release manager wants colleagues to type one short command in Claude Code to start a deployment checklist. His first draft reads like a manual addressed to those colleagues.

According to `/plugin-dev:create-plugin`, the guided workflow command in the plugin-dev plugin, this is a user-invoked skill, also called a slash command. Its `SKILL.md` should include three frontmatter fields in the header block at the top of the file: `description`, `argument-hint` and `allowed-tools`. The create-plugin command's own header shows two of them in use:

```yaml
description: Guided end-to-end plugin creation workflow with component design, implementation, and validation
argument-hint: Optional plugin description
```

His draft also needs a different reader. The command says to write the instructions "FOR Claude (not TO user)", so the body should direct Claude's steps instead of explaining them to colleagues.